A coffee roaster's part-time admin received a new token for the containers that connect Claude to the roast-schedule app. She needs to know where it goes, with which permissions, and how to confirm it was saved.

On a Docker Compose install of a Claude Enterprise MCP tunnel, the connect token belongs in `data/connect-token`, with mode `0400` and both owner and group set to `65532`. From the deployment directory, she runs:

```bash
(
  sudo -v && printf 'Connect token: ' && read -rs TOKEN; echo
  [ -n "$TOKEN" ] && printf %s "$TOKEN" |
    sudo install -m 0400 -o 65532 -g 65532 /dev/stdin data/connect-token &&
    sudo ls -l data/connect-token
)
```

A listing with the current time and a size above zero confirms the write. This step is for correcting a wrong domain or ID when the install's token isn't on the correct tunnel's page; an added host waits for a later step. Research preview tunnels need release 3.0.0 or later.